`/brand-voice:enforce-voice` in Tribe AI's Brand Voice plugin for Claude Cowork relies on a skill named brand-voice-enforcement. Once the user's brand guidelines are loaded, the command has Claude follow that skill's instructions through a series of steps. The first step is to analyze the content request along four lines: its type, its audience, its key messages and its requirements.